**`client.beta.sessions.events.send` inside the stream's `with` block**

`client.beta.sessions.events.send` delivers a `user.message` to a Claude Managed Agents (beta) session. Anthropic's Python preview example calls it after the stream is open, within the `with` block, then dispatches on `event.type` using `match` inside `for event in stream`. A connection opened after a model request started gets no deltas for that in-flight event.

```python
with client.beta.sessions.events.stream(
    session.id, event_deltas=["agent.message"]
) as stream:
    client.beta.sessions.events.send(
        session.id,
        events=[{"type": "user.message", "content": [{"type": "text", "text": "List the open TODOs."}]}],
    )
    for event in stream:
        match event.type:
            case "event_delta":
                print(event.delta.content.text, end="")
            case "session.status_idle":
                break
```